**Q: We use Claude Code on Bedrock. Did 2.1.251 change anything about `/radio` or that pull request badge in the footer for us?**

It changed both. Claude Code 2.1.251 made `/radio` available on Bedrock, Vertex AI, Foundry, and Claude Platform on AWS, and also when telemetry is disabled.

The footer PR badge changed how it gets its data. On Bedrock, Vertex, and Foundry, and when telemetry is off, the badge began calling the GitHub API directly instead of running `gh pr view`. It makes that call via `gh auth token`, `GH_TOKEN`, or `GITHUB_TOKEN`. Bedrock appears in both lists, so your team gets `/radio` and the direct GitHub API call.